File records in the Activity Feed come from the beta file checks of Inference hooks (Claude Enterprise) and mirror the records kept for requests. One is added for a denied file, and one for a file that proceeded because no verdict could be obtained. Such a record states that a file was concerned and contains no other file data. Three cases add nothing: a file refused for its size, a file refused with no verdict, and a file that proceeds because Anthropic can't read whether the organization may use Inference hooks.